Tools that work by patching `httpx` need that name to lead to the library that actually carries the Anthropic Python SDK's traffic, which is the fork `httpx2`. One function arranges this process-wide: `httpx2.alias_httpx()`. Timing is the condition. A single call at startup is enough, but it has to run ahead of the first `httpx` import anywhere in the process.

```python
# First lines to run at startup
import httpx2

httpx2.alias_httpx()
```